**Troubleshooting Microsoft Entra ID setup for Claude in Microsoft Foundry (Ruby, Rust, PHP, Java)**

Claude in Microsoft Foundry can authenticate with Microsoft Entra ID tokens. What you must install for that varies by SDK language, so a missing piece is the first thing to look for.

**Ruby: the token provider cannot get a token.** The gem is installed with `bundle add anthropic`. For Entra ID, you pass the client a token provider, the component that supplies its tokens. The provider in Anthropic's Ruby example fetches them from the Azure CLI, so that provider needs the CLI to be installed. The CLI is optional for Foundry in general, which makes it easy to overlook here. Its token command is `az account get-access-token`.

**Rust: Foundry or Azure crates are absent.** Compare your setup with these commands, noting the `foundry` feature flag on the first:

```bash
cargo add anthropic --features foundry
cargo add tokio --features macros,rt-multi-thread
cargo add anyhow azure_core azure_identity
```

The third line is the addition for Entra ID authentication. It brings in the Azure Identity library and `anyhow`.

**Java: the Azure Identity library is not in the build.** Declaring `com.anthropic:anthropic-java:3.27.0` and `com.anthropic:anthropic-java-foundry:3.27.0` in Gradle or Maven covers the SDK. Entra ID additionally calls for `com.azure:azure-identity`.

**PHP: only the SDK was installed.** The install command names Guzzle alongside it:

```bash
composer require "anthropic-ai/sdk" "guzzlehttp/guzzle:^7"
```